**What would the buffered default have done with the same bad parameter?**

*Writing a postmortem. A Claude API tool with `eager_input_streaming: true` received invalid JSON, and my draft blames the flag.*

Revise the draft, because the flag did not create the failure. Under the default, where the API buffers and validates each tool-input parameter before emitting it, the server would have delivered that same broken parameter as a single string value. Eager mode streams fragments as they are generated and moves the handling of the failure to your client. The action items therefore belong in client code: validate parsed input against the tool's schema, run tools only when `stop_reason` is `tool_use`, guard the SDK's parse errors, and return an `is_error` tool result when you still hold the `tool_use` block.